Inside a dental-supply catalog tool lives a helper function that prepends `anthropic.` to every model name, left over from an Amazon Bedrock experiment. The team now calls Claude Platform on AWS, the Anthropic-operated service reached through an AWS account, and wonders whether the helper still belongs in the request path.

It should go. Claude Platform on AWS uses model IDs identical to the first-party Claude API, with no Bedrock-style ARNs and no `anthropic.` prefix. The `model` value is the plain ID, such as `claude-sonnet-5-6` for Claude Sonnet 5.6 or `claude-haiku-4-5` for Claude Haiku 4.5. With the beta Python client:

```python
from anthropic import AnthropicAWS

client = AnthropicAWS()
message = client.messages.create(
    model="claude-haiku-4-5",
    max_tokens=1024,
    messages=[{"role": "user", "content": "Describe this product: nitrile gloves."}],
)
```